**Q: Once the server is built, how does mcp-builder have Claude find out whether a model can actually use it?**

Through evaluations. In Anthropic's mcp-builder skill, Phase 4 (Create Evaluations) comes after the MCP (Model Context Protocol) server is implemented. Its purpose is to test whether LLMs can effectively use the server to answer realistic, complex questions. The process has four steps:

1. **Tool Inspection**: list the available tools and understand their capabilities.
2. **Content Exploration**: explore the available data using read-only operations.
3. **Question Generation**: create 10 complex, realistic questions.
4. **Answer Verification**: solve each question oneself to verify the answers.

The skill directs Claude to load its Evaluation Guide for the complete guidelines.